Merchants on an e-commerce platform install plugins while talking to a store assistant, and each plugin brings tools that may never be used. The developer wants these defined mid-conversation but deferred, and has a habit of adding a cache marker to every tool.

The Claude API beta `inline-tools-2026-09-15` supports deferral for tools defined by value. The flag goes inside `definition`:

```json
{
  "type": "tool_addition",
  "tool": {
    "type": "tool_definition",
    "definition": {
      "name": "print_label",
      "description": "Print a shipping label for an order.",
      "input_schema": {"type": "object", "properties": {"order_id": {"type": "string"}}},
      "defer_loading": true
    }
  }
}
```

The caching habit has to change, because a deferred definition must never carry `cache_control`. For a definition that is not deferred, there are two possible places for `cache_control`: on the `tool_addition` block or in the definition. Pick one of them, since setting both is not allowed.